**Q: I assumed that Zero Data Retention covers Claude Managed Agents and that a session's history vanishes when the work finishes. True?**

Neither assumption holds in general. Claude Managed Agents (beta) is not eligible for Zero Data Retention (ZDR). There is a single exception, which is self-hosted Managed Agents under Legacy ZDR. As for history, sessions are stateful resources: the transcript of a session stays stored until you delete it, so finishing a task does not remove it. If you want a transcript from Claude Managed Agents gone, deleting it is a step that you have to take yourself. Unless your setup is self-hosted and under Legacy ZDR, treat the feature as outside ZDR.